Priya runs a booking tool on several servers behind a load balancer. Her tool pauses mid-call to ask the traveler a question, and the answer keeps arriving at a server that knows nothing about the call.

The Model Context Protocol (MCP) proposal SEP-2322, "Multi Round-Trip Requests", describes this gap. The question is an elicitation request, and the client sends its response as a separate request, which the load balancer routes independently of the original tool call. The proposal names two existing ways to match them up: a persistent storage layer shared across server instances, or statefulness in load balancing. It then proposes a mechanism that needs neither.

SEP-2322 is a Standards Track proposal created 2026-02-03. Its status is Final and it is preserved as a historical record, so Priya should build against the current MCP specification, which is authoritative.